Tomás, a mobile developer, saw Claude commenting on pull requests at a friend's company and went looking for the switch in his own account. He is a regular member of his company's Claude organization and can't find a way to enable it.

The feature is Code Review, which has Claude review GitHub pull requests for organizations on Team and Enterprise plans. Turning it on is a job for an Owner or a Claude Ship admin of the Claude organization, so Tomás needs to ask someone who holds one of those roles.

That person checks the requirements, installs the Claude GitHub App, and makes three choices: the repositories to cover, the review level (how thorough each review is), and when reviews run. Tomás can speed things up by sending the admin a list of the repositories his team wants included.